Narrowing a TRES Finance gap review to certain tokens happens after the data arrives. A request such as "just BTC" leads Claude to fetch the reconciliation results first and then drop every row whose `asset.symbol` differs from the requested symbols, ignoring upper or lower case. A request that mentions no asset leaves the results unfiltered, so every gap between ledger and on-chain balance is shown. This optional filtering is specified by `tres-recon-gaps`, a skill in the TRES Finance plugin for Claude Code.